Two minutes and 30 seconds are the timings to know when an agent's sandbox gets a customer's OAuth access token through a file, under Linked billing in the Claude Platform OAuth beta. During a token's final 2 minutes, the Anthropic SDK reads the credentials file again, and the Java SDK does so during the final 30 seconds. On the writing side, a token with 30 seconds or less to live doesn't go into the file. All of these timings count back from the file's `expires_at` value.